**Glossary: session lifecycle terms in Claude Managed Agents**

Claude Managed Agents is in beta (beta header `managed-agents-2026-04-01`). These entries cover the vocabulary for pausing a session and returning to it.

**Idle.** The state reported by a `session.status_idle` event: the agent has stopped and is waiting for input. The event's `stop_reason.type` gives the reason.

**`end_turn`.** A `stop_reason.type` with two possible causes. Either the agent completed its turn, or it applied a `user.interrupt` that you sent. In the second case the `user.interrupt` event appears on the stream and the idle event closes the turn. An interrupt ends no open workflow runs, so a run that is still going can hold the session at `running`, and the idle event might not arrive.

**Resume.** Giving an existing session more work. Sessions persist between interactions, so no dedicated call is involved. An ordinary `user.message` addressed to the ID you stored is enough. In the Python SDK:

```python
client.beta.sessions.events.send(
    session.id,
    events=[
        {
            "type": "user.message",
            "content": [{"type": "text", "text": "Add a changelog entry for that refactor."}],
        },
    ],
)
```

**Conversation history.** The record of the session's exchanges. It is retained until you delete the session.

**Checkpoint.** A capture of the sandbox that Claude Managed Agents takes when the session goes idle. It holds the complete sandbox state, including the filesystem, the installed packages, and whatever files the agent created.

**30-day window.** The period for which sandbox state is preserved. The count begins when the sandbox is created, and using the session does not lengthen it. Once it has passed, files and installed tools cannot be recovered, and resuming gives the agent a fresh sandbox.

**Outputs.** The place where the agent should write important artifacts before the window closes, if your workflow relies on what the sandbox contains.